Holding the HTTP response until the work is done ties a request to a job that should outlive a failed connection. The example Python handler for webhook-triggered, self-hosted Claude Managed Agents workers (beta) does hold its 200 `{"status": "ok"}` until the queued work finishes, yet a delivery that drops or times out cannot cancel the item. A canceled wait, seen as `asyncio.CancelledError`, produces 503 `{"status": "shutting down"}`. The separation comes from awaiting the queue-draining `task` through `asyncio.shield`:

```python
try:
    # Shielded: a dropped or timed-out delivery must not cancel the item; shutdown() does.
    await asyncio.shield(task)
except asyncio.CancelledError:
    return {"status": "shutting down"}, 503
return {"status": "ok"}, 200
```